Knowing which participants feed each analysis requires a protocol to name and describe its analysis datasets clearly. Possible choices include an Intention-to-Treat dataset, a Modified Intention-to-Treat dataset, a Safety dataset, a Per-Protocol dataset and further datasets for sensitivity analyses, and the list is a guide rather than a closed set. This guidance appears as 9.3 Populations for Analyses in FDA-Clinical-Protocol-Template.md, which Anthropic publishes with its clinical-trial-protocol skill in the GitHub repository anthropics/healthcare.